**A leftover balance with no active Claude plan**

A person who ends their Claude Pro, Max, or Ultra subscription while still holding prepaid funds for extra usage won't get that money back, and canceling doesn't remove the balance from the account either. Spending it requires having an active paid plan. This balance consists of usage credits, the pay-as-you-go credits that cover work past a plan's included usage limits.